Get Session Resource and Delete Session Resource are endpoints in the Claude API beta that each act on a single resource of a session. Both use the path `/v1/sessions/{session_id}/resources/{resource_id}`, where `{session_id}` names the session and `{resource_id}` names the resource. Get Session Resource uses the GET method and retrieves the resource. Delete Session Resource uses the DELETE method and removes it.

```
GET    /v1/sessions/{session_id}/resources/{resource_id}
DELETE /v1/sessions/{session_id}/resources/{resource_id}
```